A developer building a team-level Claude dashboard for a media agency sees it crash as soon as someone selects one department. The company-wide view works, but several numbers come back empty for the department.

This is how the Claude API's Get Activity Summaries endpoint (`GET /v1/organizations/analytics/summaries`) behaves when `filter[]=rbac_group_id:{id}` scopes the response to an RBAC (role-based access control) group. Five seat-related fields are null:

- `assigned_seat_count`
- `pending_invite_count`
- `daily_adoption_rate`
- `weekly_adoption_rate`
- `monthly_adoption_rate`

Seat and invite counts are org-wide, and the adoption rates are derived from them. Seat assignment has no per-group analogue. The dashboard should accept null there and show active user counts such as `daily_active_user_count` instead. The endpoint is available on a Claude Enterprise plan with an API key that has the `read:analytics` scope.